A freelance developer builds agents for her own studio and for a client's research lab, each with its own Claude API organization. She keeps two Terraform folders and signs in again every time she switches.

Anthropic's Terraform provider can work as several identities in one configuration. Each extra identity gets its own aliased provider block, and that identity may belong to a different organization:

```hcl
provider "anthropic" {
  organization_id = var.organization_id
}

provider "anthropic" {
  alias           = "research"
  organization_id = var.research_organization_id
  profile         = "research"
}
```

The second block uses the profile from `ant auth login --profile research` and nothing else, because setting `profile` makes a block ignore other credentials in the environment. That login also makes `research` the active profile, which the first block would pick up, so she runs `ant profile activate default` afterward.